**Every way `refresh_connection()` can finish**

*Writing the caller now. What comes back, what gets raised?*

Anthropic's Python `refresh_connection()` sample for Linked billing tokens (Claude Platform OAuth, beta) has four kinds of ending:

- **Success:** it returns `(access_token, expires_at)`, with the expiry in Unix seconds.
- **`RefreshOnHoldError`:** the customer's refresh token must not be sent again.
- **`httpx2.HTTPStatusError`:** `auth.claude.com` refused the request, and the refresh token remains usable. A `429` on the first request ends this way.
- **`httpx2.ConnectError` or `httpx2.ConnectTimeout`:** the first request never connected, so the exception is re-raised and the token was never sent.

```python
access_token, expires_at = refresh_connection(connection_id)
```

Treat `RefreshOnHoldError` as a stop signal. Catching it in order to try again is unsafe, because resending that refresh token can end the customer's link.